`discover-brand` is the skill that orchestrates discovery in Brand Voice, Tribe AI's plugin for Claude Cowork. Its `references/` folder has two files. The first, `search-strategies.md`, contains query patterns specific to each platform. The second, `source-ranking.md`, contains the ranking algorithm and the categories.

```
├── discover-brand/
│   ├── SKILL.md                     # Discovery orchestration
│   └── references/
│       ├── search-strategies.md     # Platform-specific query patterns
│       └── source-ranking.md        # Ranking algorithm and categories
```